**How many summary requests can run at once?**

*We have a discovery set of several thousand long filings. Can I fire them all at the Claude API simultaneously, or is there a ceiling?*

Parallel calls are the right approach, and there is a ceiling. A long document with a large number of tokens might need up to a minute for Claude to summarize, so a one-at-a-time loop over thousands of filings could run for many hours. Sending API calls in parallel lets the collection finish in a reasonable timeframe.

The maximum number of calls that can run in parallel is determined by Anthropic's rate limits. Look those up before choosing your concurrency level, and size your worker pool to stay within them.